**`sound` in `$.theme.set` (Claude Code mods)**

`sound` is an attribute that a Claude Code mod passes to `$.theme.set` to give its theme background sound plus short sounds for events. It plays in the Claude Desktop app's Code tab and needs Claude Code v2.1.329 or later there, so check the version in the Code tab before relying on it. The terminal, the VS Code extension, and the mobile app play no theme sound. In this JavaScript, `look` is the rest of the theme:

```javascript
await $.theme.set({ ...look, sound })
```